**Q: Dataiku Headless can build things too, not only inspect them, right?**

Yes. Inspection is one half of what Dataiku Headless offers, and building is the other. The plugin, made by Dataiku and listed in the Claude plugin marketplace, lets an agent "drive Dataiku Cobuild to build project-level assets", in the words of its description. The building therefore goes through Dataiku Cobuild, which the agent drives, and the stated scope of what gets built is assets at the project level. For looking at what already exists in Dataiku, such as projects, datasets and recipes, the plugin provides typed MCP (Model Context Protocol) tools.